A connect -> receive -> reconnect sequence in the service logs, together with JSON from the token and API probes, is the expected outcome when validating a Zoom WebSockets service. The sequence is observed by tailing app logs during forced reconnect tests:

```bash
pm2 logs your-websocket-service --lines 120
```

The API probe is a basic GET that uses the token:

```bash
curl -X GET "https://api.zoom.us/v2/users/me" \
  -H "Authorization: Bearer $ZOOM_ACCESS_TOKEN"
```

Both commands come from the "WebSockets 5-Minute Preflight Runbook" in the partner-built Zoom plugin for Claude.